**Telling Claude that a retrieved policy is outdated**

*So my custom tool pulls HR policies and hands them to Claude as `search_result` blocks through the Claude API. Sometimes I'd love to tack on a note like "superseded in part, see the newer version." Is there a spot for that?*

Nest the note inside one of the results. A `tool_result` containing search results can't hold a standalone `text` block (that triggers a validation error), but each `search_result` has its own `content` array of text blocks, and your note can be one of them:

```json
{
  "type": "search_result",
  "source": "https://docs.company.com/leave-policy",
  "title": "Leave Policy",
  "content": [
    { "type": "text", "text": "Employees request leave through the HR portal." },
    { "type": "text", "text": "Note: superseded in part, see the newer version." }
  ],
  "citations": { "enabled": true }
}
```

Placed there, the note is citable like the policy text itself, attributed to that result's source and title.